An open-source contributor has a pull request waiting. Reviewers may comment at any moment and CI may fail, and he is tired of refreshing the page.

Claude Code's `/loop` command re-runs a prompt on an interval, so he can hand over the watching:

```
/loop 5m check my PR, address review comments, and fix failing CI
```

Here `5m` is the interval, and the rest is the prompt that gets re-run.

There is one limit to plan for. `/loop` runs on his computer, so if he turns the machine off for the night, the loop stops. To keep the work going without his computer, he can move the loop to the cloud by creating a routine with `/schedule`, which was in research preview as of June 30, 2026.